**Q: How do I pull down the actual content of one version of an organization plugin in Go, and what type do I get back?**

A: Use `client.Organization.Plugins.Versions.Download` in the Anthropic Go SDK (anthropic-sdk-go). It sends GET /v1/organizations/plugins/{plugin_id}/versions/{version}/content. The return value is a raw `*http.Response` from Go's standard library, so you read the content from the response body yourself. This differs from `Versions.Get`, which returns the typed struct `*anthropic.PluginVersion`. Watch the argument order: the string after the context is the version, not the plugin ID, and it is followed by an `anthropic.OrganizationPluginVersionDownloadParams` value.

```go
// params: anthropic.OrganizationPluginVersionDownloadParams
resp, err := client.Organization.Plugins.Versions.Download(ctx, version, params)
if err != nil {
	return err
}
defer resp.Body.Close()
data, err := io.ReadAll(resp.Body)
```